The `inference_geo` parameter sets the inference geography on Claude Platform on AWS, and its value affects price for Claude 4.6 and later models. Setting it to `"us"` applies a 1.1x pricing multiplier:

```
inference_geo: "us"
```

The default value, `"global"`, uses standard pricing:

```
inference_geo: "global"
```